Oksana spots a typo in a Claude Plugin that her engineering organization keeps synchronized from a repository. She wants to skip the repository and send the corrected files straight to Claude over HTTP.

That route is closed for this Plugin. In the Claude Plugins API, which is available to Claude Enterprise organizations only, Create Plugin Version (`POST /v1/organizations/plugins/{plugin_id}/versions`) accepts uploads solely for a Plugin in a `manual` marketplace. A Plugin synchronized from a repository gets its versions from that repository, so the repository is where Oksana's fix belongs.

When she later automates releases for several Plugins, she sorts them by the same rule. Those in a `manual` marketplace are updated by uploading files through Create Plugin Version, and the synchronized ones are updated by changing their repositories.